**Assigning effort levels by task**

Effort levels in the Claude API are meant to be fitted to the job. `low` belongs with tasks that are simple or sensitive to speed, and there it can cut response times and costs significantly. Higher levels pay off for agentic coding and for complex reasoning. This Python request, using `client = anthropic.Anthropic()`, gives a simple task to Claude Haiku 5.5 at the low setting:

```python
response = client.messages.create(
    model="claude-haiku-5-5",
    max_tokens=4096,
    messages=[{"role": "user", "content": "Suggest a title for a note about team lunch plans"}],
    output_config={"effort": "low"},
)
```